**Q: I'm new to the Claude Code sandbox. Is there a way to have it check with me before a command opens certain folders?**

Yes, the setting is `sandbox.filesystem.ask`. It was added in Claude Code 2.1.354, released December 21, 2026. The setting lists paths that sandboxed commands, meaning commands that run inside the sandbox, can't open until you allow them on a prompt.

For example, if you list a build output folder there, a sandboxed command can't open that folder until you approve it on the prompt. If you're unsure whether your install has the setting, run `claude --version` and compare the result with 2.1.354.